**I added `output-300k-2026-03-24` and planned to make ordinary, non-batch calls to Claude Opus 4.8 for a 250K-token response. Will that work?**

Not on ordinary calls. The synchronous Messages API limits Claude Opus 4.8 to 128K output tokens, and the larger allowance belongs to the Message Batches API. Two things have to be true to get up to 300K output tokens from Claude Opus 4.8: the request goes through the Message Batches API, and it carries the beta header `output-300k-2026-03-24`. A 250K-token response fits within that 300K limit, so submit the job as a batch request. The feature is in beta. Batch API requests also cost 50% less on input and output.